A travel planner on a Max plan spends the morning comparing hotels in her office browser with Claude's help. She used to paste the whole conversation into an email to herself so that she could pick it up on her laptop at home.

That workaround is unnecessary with the Claude in Chrome side panel. On Pro, Max, Ultra, and Team plans, the panel runs as a Claude Cowork session, and the same is true on Enterprise plans where an admin has enabled it. Conversations from the panel are saved to her history, and she can reopen them on her other devices. The change also explains why the panel may look different than it once did: it shares its interface with Cowork on the web and on desktop.